A translation agency's portal must quote a price for each uploaded brochure. The developer has been multiplying the page count by a guessed average, and the quotes miss badly because some brochures are nearly all pictures while others are packed with small print.

Claude Platform's token counting feature fits here: it can be used to estimate the cost of processing a specific PDF. A flat average falls short because a PDF's token count depends on both the total extracted text and the number of pages. Text typically ranges from 1,500 to 3,000 tokens per page according to density, and each page image adds up to 1,568 visual tokens on every model. Running token counting on the actual brochure bases the estimate on that file. Since PDFs use standard API pricing with no additional PDF fees, the quote needs no extra document charge.